**Q: We want a standard way to step into MCP context operations, check them, and modify them. Does any MCP group cover this?**

Yes. The Interceptors working group of the Model Context Protocol (MCP) focuses on standardizing how context operations are intercepted, validated, and transformed, which matches the three things you want to do. It has five leads:

- Sambhav Kothari
- Peder Holdgaard Pedersen
- Kurt Degiorgio
- Uk-Jae Jeong
- Ola Hungerford

Be aware that Interceptors has no Discord channel listed yet, even though it is an active working group. Most other MCP working groups do have one, so the absence here can be surprising.